Dana administers her company's Anthropic organization. She pastes her Admin API key into a terminal command meant to let a deploy job authenticate with its own identity tokens, and the key is refused.

The Claude API's beta Create Federation Rule endpoint does not accept Admin API keys. It requires an OAuth access token with the `org:admin` scope, obtained from `ant auth login --scope org:admin` or from a workload identity federation rule. That token goes in the `Authorization` header:

```bash
curl https://api.anthropic.com/v1/organizations/federation_rules \
    -H 'Content-Type: application/json' \
    -H 'anthropic-version: 2026-10-21' \
    -H "Authorization: Bearer $ACCESS_TOKEN" \
    -d @rule.json
```

Here `$ACCESS_TOKEN` holds the OAuth token and `rule.json` holds the rule's JSON body. With an OAuth token Dana can set the rule's `oauth_scope` to `workspace:developer` or `workspace:inference`. Other scopes may need a Console session.